**Q: Some of my listings don't say what they fit or what they're made of. My understanding is that Claude leaves those gaps alone instead of guessing during a catalog refresh. True?**

A: True. The `seo-ai-visibility` skill in Anthropic's Small Business plugin tells Claude never to invent product facts. Dimensions, materials, compatibility, certifications and country of origin must come from the existing product data or from the store owner. When one of them is missing, Claude is to write around the gap and flag it, with a note such as "compatibility list needed for 14 products". The skill gives a commercial reason for the rule: a wrong compatibility claim generates returns. The owner can then supply the missing details.